**Q: Where does Anthropic write up how it tested Claude Fable 5.2 for safety and how it decided to deploy it? I keep looking for a standalone Fable report.**

The document you want is the system card, and it's a shared one. It holds the safety evaluations and deployment decisions for Claude Fable 5.2 together with those for Claude Mythos 5.2, at https://www.anthropic.com/document/claude-fable-5-2-mythos-5-2-system-card. Claude Mythos 5.2 offers the same capabilities as Claude Fable 5.2 and shares its specifications and pricing, but only organizations verified through Anthropic's verification programs, such as the Cyber Verification Program, can get it. So when you see both model names on the card, you've found the right document for `claude-fable-5-2`.